**Starting from the path you already know**

Tobias builds command-line tools and is used to reaching his Linux files from Windows through addresses that begin with `\\wsl.localhost\`. In Claude Code Desktop on Windows he opens the ordinary folder picker and heads to such an address out of habit. Then he wonders whether he should back out and choose his WSL 2 distribution from a menu first.

He can carry on. When a `\\wsl.localhost\...` folder is opened from the normal folder picker, Claude Code Desktop reopens it inside that distribution. The result is a WSL session, in which the Claude Code process, its tools, and git run on the Linux side with native Linux paths. This is a second way in, alongside picking a distribution when starting a new session in the Code tab. It needs Windows 10 or 11 with WSL 2, and `git` inside the distribution.